**Q: I'm sketching a team of agents on Claude Managed Agents, and my plan was to reuse one prompt and one big tool list for everybody to keep things simple. Is that how it's normally set up?**

The Claude Cookbook multiagent recipe does the opposite. Each specialist subagent gets three things of its own: a system prompt, an output shape, and only the tools its job needs.

In the recipe's sales-proposal team, the researcher has web search and returns priorities, recent moves, pain points and sources. The case-study picker reads the local library and returns its two picks. The pricing modeler works from `pricing_rules.md` and the seat count and returns pricing options. A coordinator agent, set up through the `multiagent` config in the Managed Agents beta, sequences the three.